# Decision guide: what to keep from the Zoom scribe-quickstart

Zoom publishes an official sample for Scribe in the zoom/scribe-quickstart repository. The Zoom plugin for Claude reviewed it in its Scribe skill's Samples Validation reference, which sets limits on how far several of the sample's choices apply. Use the questions below before carrying those choices into your own project.

**Which Node version does your deployment run?** The sample assumes Node `>=24`. The validation calls this stricter than many deployment environments actually need, and its advice is to verify your runtime before you copy that constraint unchanged.

**How will batch jobs get AWS access?** Scribe's batch mode commonly injects AWS credentials into request payloads, and the sample takes those credentials from the environment. The validation cautions that a production pipeline may prefer pre-signed URLs, or may want to use only short-lived STS credentials, which are temporary AWS credentials.

**How large is your fast-mode workload?** Fast mode can be proxied on your server as multipart upload handling, even though the docs show JSON examples. If you are building a small fast-mode demo, the validation says `multer` memory storage is enough. That finding is stated for small demos only.

**Do you need retries, queues or stored transcripts?** The validation describes the quickstart as an app demo. It is not a complete production reference for job retry policy, durable queues or transcript storage, so a pipeline that depends on any of those three cannot treat the sample as a full model for them.